**Legacy ZDR eligibility rules for Claude Opus 5.6**

Legacy ZDR (legacy zero data retention) does not automatically extend to Claude Opus 5.6; only some organizations that hold the arrangement are eligible. Four cases decide the path, and an organization follows the first one that describes it:

1. It runs a platform offering Claude to its own customers.
2. It uses Claude through a cloud provider.
3. It has an Anthropic account team.
4. It has no account team.

Requests that use Enterprise Frontier Safeguards (EFS) and apps that use App Attest are outside these rules.